**Exercise with solution: write a budgeted request from a short spec**

*Spec.* Using the Claude API Python SDK, stream a request that asks `claude-opus-5-6` for a refactor plan. Use high effort and `max_tokens` of 128000. Give the model a task budget, meaning an advisory token allowance for its whole agentic loop, of 64,000 tokens. Print the usage at the end.

Before reading on, decide where the budget goes, what enables it and which fields it needs.

*Solution.*

```python
client = anthropic.Anthropic()

with client.beta.messages.stream(
    model="claude-opus-5-6",
    max_tokens=128000,
    output_config={
        "effort": "high",
        "task_budget": {"type": "tokens", "total": 64000},
    },
    messages=[
        {"role": "user", "content": "Review the codebase and propose a refactor plan."}
    ],
    betas=["task-budgets-2026-03-13"],
) as stream:
    response = stream.get_final_message()

print(response.usage)
```

*Marking guide.* Award a point for each of the following:

- `task_budget` is nested in `output_config`.
- The call is made through `client.beta.messages`, and `betas` carries the header `task-budgets-2026-03-13`, since the feature is in beta.
- `type` is `"tokens"`, the only value it ever takes.
- `total` is 64000, and the learner can say what it pays for: thinking, tool calls, tool results and output, all drawn from the same figure.

*Extension.* Which other model names could replace `claude-opus-5-6`? The beta also supports these:

- Opus: `claude-opus-5-5`, `claude-opus-5`, `claude-opus-4-8`, `claude-opus-4-7`
- Sonnet: `claude-sonnet-5-6`, `claude-sonnet-5-5`
- Haiku: `claude-haiku-5-5`
- Fable: `claude-fable-5-2`, `claude-fable-5-1`, `claude-fable-5`
- Mythos: `claude-mythos-5-2`, `claude-mythos-5-1`, `claude-mythos-5`, `claude-mythos-preview`